**Catching a fixed file on an outdated page**

A corrected export does not prove that customers see the correction, because the live page may still display the old version. Confirming this means opening each published page, for example from a list of URLs in a CSV file such as asset-urls.csv, and repeating the brand checks on what renders. Claude in Chrome lets Claude do that as a follow-up to a folder audit in Claude Cowork.